Lena has been rewriting a parser with Claude Code and wants tests drafted while she keeps coding. A teammate changed a setting so that Claude no longer branches the conversation by itself, and she assumes she has lost the ability to branch it too.

She hasn't. A fork is a Claude Code subagent that inherits the entire conversation so far. Claude can start one on its own while fork mode is on, which is the default. A user can start one with `/subtask` followed by a task, whether or not fork mode is on:

```text
/subtask draft unit tests for the parser changes so far
```

Claude Code names the fork from the first words of the task, so Lena can recognize it by how she phrased the request. One exception applies: when agent view is turned off, `/subtask` isn't available and `/fork` starts the forked subagent.